**`requestChecksumCalculation: "WHEN_REQUIRED"` for Claude upload URLs**

The option `requestChecksumCalculation: "WHEN_REQUIRED"` is set when creating a storage service's JavaScript client. It matters for remote MCP servers that sign upload URLs for Claude under the experimental File Uploads and Downloads extension (`io.modelcontextprotocol/files`). A server needs it when the query of its signed URL holds `x-amz-checksum-crc32=AAAAAA%3D%3D`, a value that names the checksum of an empty body.

```js
requestChecksumCalculation: "WHEN_REQUIRED"
```